Two Claude Console organizations list Dmitri as a member: his agency's, and that of a client whose hiking-trail guide app he is finishing. His `ant` CLI sign-in named `trails` was made under the agency, and each new sign-in goes back there, because a profile (a named, saved sign-in) keeps its organization and workspace for later sign-ins.

The `ant` CLI, which calls the Claude API from a terminal, holds the organization in the profile's `organization_id` key, and `ant profile set` can write it. Dmitri changes the organization, names the client's workspace, and signs in again:

```bash
ant profile set organization_id <organization-id> --profile trails
ant profile set workspace_id wrkspc_01... --profile trails
ant auth login --profile trails
```

The final sign-in matters, since setting `workspace_id` does not rebind credentials already issued. The same command also writes `scope` and `client_id`, along with `base_url` and `console_url`. Signing in under a new profile is the alternative.